Spawning, in a Claude Managed Agents (beta) multiagent session, starts a rostered agent in a thread with its own conversation history, and one rostered agent can be spawned many times. A lead that lists a single reviewer in its roster can send the same change to several threads of that reviewer and collect independent reviews. The lead picks whom to spawn from each agent's name and description, so the reviewer's `description` can advertise this use with the sentence "Spawn several on the same change for independent reviews."